An aquarium supply store has a Python function that reports a tank's water temperature. The owner's nephew, who writes the store's scripts, isn't sure what separates that function from one Claude can actually use.

With the tool runner, a beta feature of Anthropic's SDKs, there are two steps. Step one defines the tool using the SDK's helper, which in Python is the `@beta_tool` decorator. Step two passes the defined tool to the runner, which executes it when Claude calls it.

```python
from anthropic import Anthropic, beta_tool

client = Anthropic()

# Step 1: define
@beta_tool
def tank_temperature(tank: str) -> str:
    """Get the water temperature of a tank.

    Args:
        tank: The tank label
    """
    return "25°C"

# Step 2: run
runner = client.beta.messages.tool_runner(
    model="claude-opus-5-6",
    max_tokens=1024,
    tools=[tank_temperature],
    messages=[{"role": "user", "content": "How warm is tank B?"}],
)
for message in runner:
    print(message)
```